An administrator, Fatima, gets the same ticket every few weeks: the team's Python agent hit a limit, and nobody knows whether pay-as-you-go usage could have covered it or why it didn't.

The Python Agent SDK describes pay-as-you-go usage, called overage, in `RateLimitInfo`, the state object inside a `RateLimitEvent`. Three optional fields cover it. `overage_status` gives the status of overage usage, if applicable, as `"allowed"`, `"allowed_warning"`, or `"rejected"`. `overage_resets_at` is the Unix timestamp when the overage window resets. `overage_disabled_reason` explains why overage is unavailable, if status is `"rejected"`.

Fatima asks the developers to log all three:

```python
def log_overage(info):  # info is a RateLimitInfo
    print(info.overage_status)
    print(info.overage_resets_at)
    print(info.overage_disabled_reason)
```

All three default to `None`, so any of the printed lines may be empty of data.